**"May set their own value" and "Must use this value"**

**May set their own value** and **Must use this value** are the two choices a Claude for Government administrator sees first when adding a connector on the tenant Config page. A connector links Claude to an external service's Model Context Protocol (MCP) server. The choice concerns what organizations are allowed to do. **Must use this value** stops organizations and groups from adding connectors and from replacing the tenant's connectors.